An in-house lawyer at a logistics firm gets back a contract review from a junior colleague. Its entire comment on the vendor's liability limit reads: the number matches our standard. She suspects that is not enough.

The vendor-agreement-review skill, part of the commercial-legal plugin in Anthropic's claude-for-legal GitHub repository, takes the same view. It states that "The cap amount is the least important part of the cap" and tells Claude not to produce a single "check liability cap against playbook" line item, the playbook being the team's recorded contract positions. Claude is instructed to state four dimensions explicitly in its finding on the limitation-of-liability clause:

1. Direct versus indirect or consequential damages.
2. The cap base, meaning which fees the cap is measured against.
3. The cap-carveout interaction, meaning what sits outside the cap.
4. The team's playbook position on each dimension.